**Staging and production in different Entra tenants**

A company that runs staging clusters in one Microsoft Entra tenant and production clusters in another cannot reuse a single Anthropic federation issuer for both when authenticating to the Claude API. Each federated tenant gets a separate issuer record, with that tenant's ID in the issuer URL. At each of those tenant-specific URLs, Entra publishes an OIDC discovery document. Both records therefore use discovery mode, written as `"jwks": {"type": "discovery"}`.